**My code treats anything in `added` as connected after `setMcpServers()`. A teammate says that's wrong. Is it?**

Your teammate is right. In the TypeScript Agent SDK's `McpSetServersResult`, `added` lists the servers that Claude Code added or replaced, whether or not they connected. A server that failed to connect appears twice: once in `added` and once in `errors`, which holds the failure text. It also gets a `failed` row in `mcpServerStatus()`. To tell the cases apart, check `errors` or the status rows as well as `added`.

Earlier releases reported one case differently. Before Claude Code v2.1.257, a server whose connection attempt threw was reported only under `errors`, so code written against those versions may need updating.